# Reply to a colleague: "If we use an SDK, is authentication solved?"

Hi Priya,

Mostly yes, but a few decisions remain ours.

Here is what Anthropic's official SDKs for the Claude API give us. They format requests, handle authentication, and send the authentication, `anthropic-version` and `content-type` headers automatically. We also get type-safe request and response handling, streaming, retry logic and error handling built in, request timeouts and connection management.

One header stays with us. If our credential is a Developer API key scoped to the organization, we have to pass `anthropic-workspace-id` ourselves, even through the SDK. The header is required with that kind of key, and it names the workspace the request runs in:

```http
anthropic-workspace-id: wrkspc_01AbCdEfGhJkLmNpQrStUvWx
```

We also still pick the method. Our reporting service runs on a server with no identity provider, and it is neither a developer's own computer nor CI. That puts it in the "anywhere else" group, where a Developer API key is one of the options. App Attest is in that group too, and it is meant for an iOS or macOS app.

You asked about the script that manages our organization. Work through the Admin API or the Compliance API uses Admin API keys and tokens, so plan for those.

Finally, all of this assumes the first-party Claude API. Claude is also available through cloud platforms, and the choice rests on infrastructure, feature availability, compliance requirements and pricing preferences. If we ever move to a cloud platform, we would authenticate with that platform's own credentials.

Tomás